**Spot-checking a single record**

A board-game marketplace keeps the Access Transparency events it pulls from the Activity Feed. Its developer wants evidence that one particular event was committed to Anthropic's tamper-evident record.

The Compliance API offers an inclusion proof for this. It is part of the transparency log, a beta feature of Access Transparency for eligible customers: an append-only, signed record of your organization's events. Request the proof like this:

```text
GET /v1/compliance/transparency_log/inclusion?leaf_index={index}
```

The `leaf_index` query parameter is required. It is an integer, zero or greater, that gives the event's position in the log. A second parameter, `organization_id`, is an optional string. The call uses the same key and scope as the Activity Feed, and the response holds the proof hashes plus the signed checkpoint they verify against.